**Headers of Retrieve a Memory Version**

`anthropic-version`, `anthropic-beta`, and `anthropic-workspace-id` are the three headers listed for the Claude API's beta Retrieve a Memory Version endpoint, which fetches one history entry from a memory store. All three are marked optional. `anthropic-version` and `anthropic-workspace-id` are strings, and `anthropic-beta` is an array of beta names. The example requests for this endpoint send these two values:

```
anthropic-version: 2026-10-21
anthropic-beta: agent-memory-2026-07-22
```